A community manager notices that Claude behaves differently when an outside guest joins a Slack channel, and she asks the platform engineer where that rule was set. The engineer can answer with the Anthropic Terraform provider, which is in public beta. Its `anthropic_beta_claude_tag_slack_workspace` data source reads a Slack workspace the organization has connected. The setting `guest_policy` is what Claude does in a channel while a Slack guest is in it, and the nearest settings level that sets it decides.

The read-only `sources.guest_policy` block names the level that value comes from. It has six nested attributes: `default`, `slack_channel`, `slack_default`, `slack_grid_channel`, `slack_parent_channel` and `slack_workspace`. Setting `include_inherited` to `true` makes `settings` hold what applies in the workspace once the organization's Slack defaults are taken into account.

```hcl
data "anthropic_beta_claude_tag_slack_workspace" "community" {
  find_one_by = {
    slack_workspace_id = "T0123ABCD"
  }
  include_inherited = true
}
```